**`extract_score` and loading Promptfoo results**

`extract_score` is a Python function in the July 2024 Claude Cookbook guide on Retrieval Augmented Generation (RAG). It turns each `gradingResult` from the Promptfoo evaluation toolkit into a percentage, or `np.nan` when no score exists. Around it, the code loads the JSON, builds a pandas DataFrame from `data["results"]["results"]`, and reduces `provider` and `prompt` to their `label` when they are dicts.

```python
import json
import numpy as np
import pandas as pd

with open("data/end_to_end_results.json") as f:
    data = json.load(f)

df = pd.DataFrame(data["results"]["results"])
df["provider"] = df["provider"].apply(lambda x: x["label"] if isinstance(x, dict) else x)
df["prompt"] = df["prompt"].apply(lambda x: x["label"] if isinstance(x, dict) else x)

def extract_score(x):
    if isinstance(x, dict) and "score" in x:
        return x["score"] * 100
    return np.nan

df["score"] = df["gradingResult"].apply(extract_score)
```